Wei's dev server answers only over HTTPS on port 8443, so a plain `http` address gets him nowhere. He has been checking his changes in a separate browser.

The preview in the Claude Desktop Code tab opens `http://localhost:<port>` unless told otherwise. To point it elsewhere, Wei adds a `url` field to his server's entry in `.claude/launch.json`, the file that configures preview servers:

```json
{
  "version": "0.0.1",
  "configurations": [
    {
      "name": "my-app",
      "runtimeExecutable": "npm",
      "runtimeArgs": ["run", "dev"],
      "port": 8443,
      "url": "https://localhost:8443"
    }
  ]
}
```

The preview now opens over local HTTPS. The `url` field also fits two other common cases: apps that use `*.localhost` subdomains, and apps that sign you in through a redirect.